Consider a sample Model Context Protocol (MCP) server that accepts only version `2026-07-28` and offers tools and resources. It reports the version as `"supportedVersions": ["2026-07-28"]` and its features as a `capabilities` object, `{"tools": {"listChanged": true}, "resources": {}}`. Its `name` and `version` appear under `io.modelcontextprotocol/serverInfo` in `_meta`. The fields `"ttlMs": 3600000` (freshness in milliseconds) and `"cacheScope": "public"` (who may reuse the answer) govern caching, and `"resultType": "complete"` marks the result. All of these arrive together in the server's answer to `server/discover`.